**The verdict of the feasibility report**

The feasibility report in Anthropic's Claude Code Migration Kit, produced by `prompts/00-feasibility.md`, ends with a verdict: migrate now, later, or don't. The prompt notes that "don't" is a valid outcome of a fully sketched plan. Alongside the verdict, Claude names the single fact that would change it, which must be one the repo can't tell you, and explains how to check that fact in under a day. The report closes with what Claude read and what it ran.